**Controlling how much the model thinks**

A developer building an expense-categorizing tool on Claude Opus 5.6 wants a say in how much reasoning goes into each receipt. Her workaround is to add phrases such as "think harder" or "don't overthink" to the prompt.

The Claude API has a setting for this. Effort is the main control for how much Claude Opus 5.6 thinks, and it is set with `output_config.effort`. The default is `medium`, which is also the recommended place to start. The relevant part of the request looks like this:

```json
"output_config": {"effort": "medium"}
```

The name varies by SDK language. Java and PHP use `outputConfig.effort`, while C# and Go use `OutputConfig.Effort`. From `medium`, she can test several levels, including `low`, on her own receipts and compare quality, tokens, and cost per task.